**I keep seeing "Sprites" in the Claude marketplace. Is a Sprite just a throwaway sandbox that disappears after my code runs?**

No, the Sprites marketplace listing describes something that persists. Its definition reads: "A Sprite is a hardware-isolated execution environment for arbitrary code: a persistent Linux computer." Three properties come out of that sentence. A Sprite is isolated at the hardware level, it is meant for arbitrary code, and it is a Linux machine described as persistent. These are the listing's own claims about the product. The Sprites plugin lets Claude manage these machines through an MCP server, which includes a `destroy_sprite` tool among its eighteen tools.